**Comparing the verification modes of the UI5 Modernization plugin**

UI5 Modernization, found on the claude.com plugin marketplace, is presented there as a complete toolkit for modernizing SAPUI5 and OpenUI5 applications. Its five-phase workflow touches test infrastructure, manifest and component configuration, module system globals, deprecated API replacements, and CSP compliance. For checking its work, the plugin supports three verification modes, which differ in how much is automated and where the user comes in.

| Mode | Build and test | Distinguishing feature |
|---|---|---|
| Full autonomous | Automated | Up to three self-remediation retries |
| Half autonomous | Included | User decision points |
| Manual | Summary only | Meant for external verification |

Full autonomous mode automates the build and test steps and allows self-remediation, in which the plugin retries on its own. Those retries are capped at three.

Half autonomous mode also builds and tests, but it includes points where the user makes the decision.

Manual mode stands apart from the other two because it is summary-only. Verification happens externally, outside the plugin.

Automated browser testing is a further option. The plugin can integrate Chrome DevTools MCP for that purpose, and the integration is optional.